Someone on a laundromat chain's team keeps two screen-driving bots in one repository, one on Claude Haiku 4.5 and one on Claude Opus 4.7, and wants a single shared constant for the beta header.

One constant will not do, because the bots use the two earlier beta versions of the computer use tool, which exist alongside the `computer_toolset_20260801` toolset. Each version needs its own header on every request:

| Tool version | Beta header | Bot |
| --- | --- | --- |
| `computer_20251124` | `computer-use-2025-11-24` | Claude Opus 4.7 |
| `computer_20250124` | `computer-use-2025-01-24` | Claude Haiku 4.5 |

The first bot, for example, sends `anthropic-beta: computer-use-2025-11-24`. The header is required only by the computer use tool. A bash or text editor tool in the same request does not need it, and the toolset itself is sent with no beta header.